**Twenty reps per variant, all querying the one corpus that each prompt synthesized. Is any source of randomness still unmeasured?**

Yes: the randomness of the corpus itself. When the prompt you tune in a Claude-powered app stochastically generates the artifact that the eval scores, whether a synthesized corpus, a memory store or a retrieval index, there are two kinds of noise. One comes from scoring a fixed build, and the other from how builds differ between runs. Your reps (repeated eval runs) all read the same build, so their confidence intervals capture only the first kind. Build variance gets sampled once per variant, no gate in the hill-climb sees it, and it can be the larger of the two. More reps over that single build will not reveal it; rebuilding the artifact will.